Dana maintains a Python script for a small analyst team and keeps pasting the same twenty lines of agent setup into it whenever someone needs a quick web lookup. She wants one call per question.

The Claude Cookbook guide "The one-liner research agent" (published September 12, 2025) packages its Claude Agent SDK research agent as a reusable Python module, `research_agent/agent.py`. Its main entry point is `send_query()`:

```python
from research_agent.agent import send_query

result = await send_query("What is the Claude Code SDK? Only do one websearch and be concise")
```

This form suits independent questions, where earlier conversation doesn't matter. The module takes care of three chores internally: it displays the agent's activity while it runs, resets context for a new conversation, and renders the result. If Dana's script needs only the text, she passes `display_result=False`; the default, `True`, renders a styled HTML card in Jupyter notebooks.